**Planning aid, spending ceiling, size check**

Letting Claude know how many tokens a whole agentic loop may use, so that it paces its work and completes in time, is done with a task budget. Enforcing a hard US-dollar ceiling on one session, measured at public list prices, requires a session budget. Learning how many tokens a message contains while it is still unsent is what token counting provides. All three are Claude Platform features.